**Q: I've got a big research job with lots of separate pieces. Should I chop it into small requests so Cowork doesn't time out or run out of context?**

You don't need to split it for that reason. Claude Cowork supports long-running tasks, so Claude can work on something complex for an extended period without conversation timeouts or context limits interrupting your progress.

Cowork also does the dividing itself through sub-agent coordination. Claude breaks complex work into smaller tasks and coordinates parallel workstreams to complete them. You can describe the overall outcome of the research job and let Claude work out the subtasks. You can see what Claude is planning and doing as it goes, so you can steer when it matters.